Which values go in the request that trades a login code for a token? The developer of a wine cellar inventory app, writing Python, wants the full list.

For Sign in with Claude, a Beta Service whose parameters can change, an app that authenticates with a client assertion (a short-lived JWT from its identity provider) sends seven JSON fields. Here `code` comes from the checked callback, `stored` holds the session values, and `client_assertion()` reads the JWT from its file:

```python
response = httpx.post(
    "https://auth.claude.com/v1/oauth/token",
    json={
        "grant_type": "authorization_code",
        "code": code,
        "code_verifier": stored["code_verifier"],
        "redirect_uri": REDIRECT_URI,
        "client_id": CLIENT_ID,
        "client_assertion_type": "urn:ietf:params:oauth:client-assertion-type:jwt-bearer",
        "client_assertion": client_assertion(),
    },
)
```

A public client leaves out the last two fields, and an app with a client secret sends `client_secret` in their place. If the app uses an authentication library, replacing the library's token request with this one might make the library skip security checks.